Before a drone-mapping company launches its flight-planning app, one engineer wants an automated review that misses as little as possible. Extra findings are fine with him, since he can sort them afterward.

With Claude Opus 4.8, the way to get high recall (a large share of real bugs reported) is to ask for coverage outright. The model might follow cautious wording like "be conservative" faithfully and withhold lesser bugs. This prompt language is recommended:

```text
Report every issue you find, including ones you are uncertain about or consider low-severity. Do not filter for importance or confidence at this stage - a separate verification step will do that. Your goal here is coverage: it is better to surface a finding that later gets filtered out than to silently drop a real bug. For each finding, include your confidence level and an estimated severity so a downstream filter can rank them.
```

The confidence and severity labels give the engineer something to rank by when he sorts the list.